A tool call followed by its result is the sign that a Claude Managed Agents session can reach an MCP server through an MCP tunnel on Claude Platform (research preview). You prompt it by asking the agent to use one of that server's tools. Getting there in the Claude Console takes some last steps: drop unneeded entries from **Credential vaults** and tick the authorization checkbox if any vault stays. The agent is saved and the session opened when you click **Create session** in the dialog box.